Users of Claude Desktop on 3P with Amazon Bedrock may meet the AWS sign-in page again after a configuration update, even though they completed in-app AWS sign-in earlier. One cause is that the app looked for a saved IAM Identity Center token under a newly deployed URL and found none. Administrators should expect this at the next launch whenever they roll out a changed value for `inferenceBedrockSsoStartUrl`.